To look at what a newly created Claude Managed Agents (beta) session is doing, a Rust developer needs two values: the workspace that the API key belongs to and the session's ID. Together they form the trace URL. The ID is `session.id` on the value that the Anthropic Rust SDK returns from session creation. The workspace part is the word `default` for a key in the Default workspace and the workspace ID otherwise.

```rust
let workspace = "default"; // use your workspace ID if the key is not in the Default workspace
println!("Trace: https://platform.claude.com/workspaces/{}/agents/sessions/{}", workspace, session.id);
```